**Q: New to Claude Docs here! I guessed bold correctly, but how do I cross words out or make them look like code without clicking around?**

Strikethrough, the crossed-out style, has two shortcuts in Claude Docs: on a Mac, either Cmd+Shift+S or Cmd+Shift+X applies it. For code formatting, press Cmd+E. The other three text styles follow their initials, with Cmd+B for bold, Cmd+I for italic, and Cmd+U for underline.

On Windows, substitute Ctrl for Cmd in every one of them. That gives you Ctrl+B, Ctrl+I, and Ctrl+U for bold, italic, and underline, Ctrl+Shift+S or Ctrl+Shift+X for strikethrough, and Ctrl+E for code.